**I have some preferences I'd like Claude Code to follow in every project, not just one repo. I assume a CLAUDE.md in my home folder would do that?**

It would. CLAUDE.md is the configuration file that gives Claude Code persistent context, and one placed in your home folder applies across all of your projects. Anthropic's guide to these files names two other locations. Putting the file in a repository's root lets you share it with your team. Parent directories are the place for it in monorepo setups. For preferences meant to follow you from project to project, the home folder is the location that fits.